**How to Move from the Agent SDK Workshop to a Real Agent**

This guide is for people who have finished Anthropic's Agent SDK workshop (anthropics/agent-sdk-workshop) and want to build something real with the Python Claude Agent SDK. The workshop recommends three starting points, in the order below.

**1. Read the SDK's README and browse its examples.** The Python SDK is hosted on GitHub at anthropics/claude-agent-sdk-python (https://github.com/anthropics/claude-agent-sdk-python). Begin with the README, then open the `examples/` directory in the same repository. This is the first stop on the workshop's list.

**2. Study the cookbook agents.** A separate repository, anthropics/claude-cookbooks, holds them in its `claude_agent_sdk` directory (https://github.com/anthropics/claude-cookbooks/tree/main/claude_agent_sdk). They are production-shaped reference implementations, which makes them useful when you want to see an agent that resembles a production one.

**3. Convert your own breakout.** The breakout is the agent you worked on yourself during the workshop. Its tools return mock data, because the workshop concentrates on SDK patterns and avoids depending on third-party services that flake, rate-limit or change. Replace those mock tools with real integrations and the breakout becomes a real agent.

The third step is smaller than it may sound. A tool, meaning a capability that the model chooses to call, is defined in the Python SDK with the `@tool` decorator, and the `@tool` contract is the same whether mock data or a live service sits behind it. You swap the mock implementation for a real API call, and the agent code does not change. If one of your breakout's tools returns canned ticket records, for example, you rewrite that tool's implementation to call your actual Jira instance and leave the rest of the agent alone.